An accounts-receivable supervisor at a packaging manufacturer notices that different analysts sometimes reach different conclusions on the same business customer, partly because they aren't always sure they are looking at the same company. He wants to know what the credit tool under review is built on.

D&B Finance Analytics, listed in the Claude marketplace, is anchored by the D‑U‑N‑S® Number, which the listing calls the global standard, and it is powered by the D&B Commercial Graph™. The listing claims that, with this foundation, the product helps organizations reduce ambiguity, improve consistency and make more confident commercial credit decisions at scale. These benefits are the listing's own claims about the product. The supervisor should also know that using D&B Finance Analytics requires a D&B Finance Analytics license.